**My code treats any non-null entry in a user profile's `programs` as "program enabled." A reviewer flagged it. What's wrong?**

The reviewer is right: non-null covers three outcomes, and only one means the program applies. Each key in the `programs` field of a Claude Platform user profile, such as `cyber` or `efs`, holds either `null` or an object. The object's `status` is `active` when the program applies to the user profile, and `pending` or `rejected` otherwise. Your check would wrongly count pending and rejected profiles as enabled, so compare `status` to `active`. A `null` value means that Anthropic has no status to report for that program. If Anthropic hasn't enabled programs for your organization, every key is `null`.